**A Stop button that really stops the work**

Lukas is building a desktop app that acts as a Model Context Protocol (MCP) client. When a user presses Stop during a slow report, his code merely ignores whatever comes back, and the server keeps working on an answer that nobody will read.

MCP has a message for this. In protocol version 2026-07-28, the client sends the `notifications/cancelled` notification (`CancelledNotification`) to say that it is cancelling a request it issued earlier. The notification tells the server that the result will be unused, so any processing tied to that request SHOULD cease. Being a notification, it expects no response.

```json
{
  "jsonrpc": "2.0",
  "method": "notifications/cancelled",
  "params": { "requestId": "123" }
}
```

Lukas wires this to the Stop button and fills in `requestId`, which MUST match the ID of a request that his client previously sent.